**Claude Enterprise spend limits: the three levels**

Spend limits on Claude Enterprise plans form a hierarchical spend control system with three levels. Level 1, Organization, covers the entire Claude Enterprise org. Level 2, Group controls, covers groups with RBAC, which stands for role-based access controls. Level 3, Individual, covers a specific user. The Primary Owner or an Owner sets each level. The limits cascade, so no user can exceed the organization-level limit, and all accounts lose access to Claude Enterprise once that top limit is hit.